**Comparison: three ways the Redshift Data API matches names**

The Amazon Redshift Data API applies different matching rules in different actions. The reference in the redshift plugin of Anthropic's claude-tag-plugins repository sets out three of them.

| Where | Field | Rule |
|---|---|---|
| `ListStatements` | `StatementName` | Case-sensitive prefix |
| `ListSchemas`, `ListTables` | `SchemaPattern`, `TablePattern` | SQL `LIKE` with `%` and `_` |
| `ExecuteStatement`, `BatchExecuteStatement` | Names in `Parameters` | Case-sensitive, `[0-9a-zA-Z_]+` |

**Statement history.** `StatementName` needs no wildcard, since it already matches the start of a name. The `Status` filter interacts with it: without `Status`, only finished statements appear. Passing `ALL` includes every state, or you can pick `SUBMITTED`, `PICKED`, `STARTED`, `FINISHED`, `FAILED` or `ABORTED`. Pages hold up to 100 entries through `MaxResults` (range 0 to 100), and `NextToken` continues the list.

**Catalog browsing.** Patterns here do use wildcards, so `TablePattern` set to `event%` finds tables whose names begin with `event`. Only `ListTables` takes `TablePattern`. The `ConnectedDatabase` field, available on `ListSchemas`, `ListTables` and `DescribeTable`, supports cross-database queries by letting you browse a database other than the one you connect through.

**SQL parameters.** A parameter binds to a `:name` placeholder by exact name, with case respected:

```json
"Sql": "SELECT * FROM t WHERE id = :id",
"Parameters": [{"name": "id", "value": "42"}]
```

The value `"42"` is a string, as all parameter values are, and Redshift converts it to the type of the column. NULL cannot be sent this way and must be written literally in the SQL.